When Claude Code in the Claude Desktop app runs over SSH, the branch push and the `gh pr create` command both happen on the remote host. That host therefore needs `git` and `gh`, the GitHub CLI, configured in advance. Two checks on it confirm readiness: `git push` works, and `gh auth status` says that you are logged in. Finish this setup before clicking **Create PR**.